# Change ticket: give an Idira SWA workload access to the Claude API

**Summary.** Enable Workload Identity Federation so that the workload exchanges its SWA identity for an Anthropic access token.

**Background for approvers.** Secure Workload Access (SWA) is the part of Idira's Secrets Manager that implements SPIFFE; Idira was previously named CyberArk. The credential it hands out is a JWT-SVID, short for SPIFFE Verifiable Identity Document: a JWT with a brief life that contains the workload's SPIFFE ID.

**Preconditions on the SWA side.**

- A trust domain exists, and one of its node groups assigns this workload a SPIFFE ID.
- The workload's host runs the SWA Agent.
- The trust domain has `jwt.token_ttl` at or below `3600` seconds. Under Anthropic's default, a longer-lived JWT-SVID is rejected.

**Implementation.** Open the Workload identity page of the Claude Console (`platform.claude.com/keys/workload-identity`), click **Connect workload**, and choose **New provider** followed by **Custom OIDC**. The same issuer and rule values may be sent to the Admin API instead.

**Rule settings other than `match`.** These follow Anthropic's example rule for SWA:

| Field | Value |
| --- | --- |
| `name` | `swa-prod-my-service-account` |
| `issuer_id` | `fdis_...` |
| `target` | `{"type": "service_account", "service_account_id": "svac_..."}` |
| `workspace_id` | `wrkspc_...` |
| `oauth_scope` | `workspace:developer` |
| `token_lifetime_seconds` | `600` |

The two durations are configured in different systems: `jwt.token_ttl` on the SWA trust domain, `token_lifetime_seconds` on the Claude federation rule.

**Output.** The wizard ends by creating the rule and showing a test snippet. Copy its IDs for the workload's SDK environment variables, which include `ANTHROPIC_FEDERATION_RULE_ID`, `ANTHROPIC_ORGANIZATION_ID`, `ANTHROPIC_SERVICE_ACCOUNT_ID` and `ANTHROPIC_WORKSPACE_ID`.